When an image build needs Workload Identity Federation settings for the Claude API, copy in the profile file that has no secrets and leave out the one with tokens. The cached `access_token`, its `expires_at`, and a `refresh_token` from interactive sign-in live in `credentials/<profile>.json`, a secret file that the Claude SDK writes with mode `0600`. The `authentication` block, `organization_id`, `workspace_id`, `base_url`, and `version` live in the non-secret file to include, `configs/<profile>.json`. Both paths are relative to the SDK's configuration directory.